**Session budgets: which API offers them**

Session budgets are a beta feature of Claude Managed Agents. A session budget is an optional hard spend ceiling: the platform prices what the session consumes at public list rates and stops issuing new model requests once that cost reaches the cap. The feature is tied to Managed Agents sessions and is not available on the Messages API. For code built on the Messages API, the budget feature to use is task budgets.